# Code review: totalling spend from the Usage & Cost Admin API

A teammate submitted this Python function to total Claude API spend from the `cost_report` endpoint of the Usage & Cost Admin API. The helper `get_report` sends an authenticated GET request with an Admin API key (`sk-ant-admin...`) and returns the parsed JSON.

```python
def get_report(params):
    r = requests.get(
        "https://api.anthropic.com/v1/organizations/cost_report",
        headers=headers, params=params, timeout=30,
    )
    r.raise_for_status()
    return r.json()

def total_usd(params):
    response = get_report(params)
    return sum(r["amount"] for b in response["data"] for r in b["results"])
```

**Units.** The function's name promises dollars, but `amount` has to be divided by 100 to become US dollars. As written, the total is a hundred times too large.

**Types.** An `amount` should be treated as either a string or a number. Check `isinstance(amount, str)`, convert with `float(amount)`, and use 0 if the conversion raises `ValueError` or `TypeError`.

**Missing pages.** Only the first page is read. When `has_more` is true, the response's `next_page` value goes into the `page` parameter of the following request. The loop ends when `has_more` is false or `next_page` is empty. The Claude Cookbook's export code also bounds it with `max_pages = 20`.

**Brittle lookups.** Field names and options may evolve as this API matures, so production code must cope with unknown values. Prefer `.get()` with a default to a bare index that raises.

```python
def total_usd(params, max_pages=20):
    total, next_page, page_count = 0, None, 0
    while page_count < max_pages:
        current_params = params.copy()
        if next_page:
            current_params["page"] = next_page
        response = get_report(current_params)
        page_count += 1
        for bucket in response.get("data", []):
            for result in bucket["results"]:
                amount = result.get("amount", 0)
                if isinstance(amount, str):
                    try:
                        amount = float(amount)
                    except (ValueError, TypeError):
                        amount = 0
                total += amount / 100
        if not response.get("has_more", False):
            break
        next_page = response.get("next_page")
        if not next_page:
            break
    return total
```